**Models for raw-schema structured outputs, by family**

Raw-schema structured outputs, where a plain JSON schema sent with the request sets the shape of Claude's response, work on these models:

- Fable: `claude-fable-5-2`, `claude-fable-5-1`, `claude-fable-5`
- Mythos: `claude-mythos-5-2`, `claude-mythos-5-1`, `claude-mythos-5`, `claude-mythos-preview`
- Opus: `claude-opus-5-6`, `claude-opus-5-5`, `claude-opus-5`, `claude-opus-4-8`, `claude-opus-4-7`, `claude-opus-4-6`, `claude-opus-4-5-20251101`
- Sonnet: `claude-sonnet-5-6`, `claude-sonnet-5-5`, `claude-sonnet-5`, `claude-sonnet-4-6`
- Haiku: `claude-haiku-5-5`, `claude-haiku-4-5-20251001`

That makes twenty model IDs in total across the five families.